The Descript plugin for Claude lists "Edit video by transcript" among its key features. Descript is a video and podcast editor directed from Claude, and with this feature the user can ask Claude to cut a section according to what was said in it. The Claude marketplace listing also mentions two other requests under the same heading: trimming an intro and removing a retake.